**Which tools does the august connector expose for focus groups?**

There are five focus group tools in the august connector for Claude, which runs focus groups with digital twins of a company's users:

- `create_focus_group`
- `add_focus_group_stimuli`
- `end_focus_group`
- `get_focus_group_results`
- `list_focus_groups`

Going by their names, the tools cover creating a focus group, adding stimuli to it, ending it, fetching its results and listing focus groups. A starter prompt from august's marketplace listing shows the kind of request that focus groups serve: "Run a focus group on our new onboarding flow and show me where the segments disagree".